**Computer use or browser use?**

*Aren't computer use and browser use the same thing under two names? I need to automate a desktop app and also some websites.*

They are separate Claude API tools aimed at different environments. The computer use tool works on a desktop: it takes screenshots and controls the mouse and keyboard, which fits your desktop app. The browser use tool targets webpages, letting Claude navigate, read and interact with them in a browser environment of your own, which fits the websites. What they share is their category. Each is an Anthropic-schema client tool, so Anthropic publishes the schema and trains Claude on it, and your application performs every action and returns the `tool_result`.